After lowering effort on a code review bot built on the Claude API, an engineer ran his 25 test pull requests once. The score went from 22 to 21, and he is about to undo the change.

One case moving is too little evidence to keep or revert a cost change. A swing that small may be noise, so he should repeat trials, within the measurement budget he has approved, until the result clears it.

How large an eval he needs depends on the decision. For a per-lever decision, where a single change is kept or reverted, a smaller project eval like his 25 cases is acceptable provided the trials are repeated. For the production cutover, the published bar is around fifty cases and at least five trials per configuration. He repeats his small set now and expands to about fifty cases before switching the live bot over.